**Q: I've run AI governance for years. Why should I sit through an interview before this plugin does anything?**

The cold-start-interview skill of the ai-governance-legal plugin (Anthropic's claude-for-legal repository) has an answer for users who push back on the time cost. Every triage, impact assessment, vendor review and policy-monitor sweep reads from the configuration the interview writes. A generic configuration therefore gives generic output: a default use-case registry, default red lines, a default vendor-AI position matrix, and a triage that treats a resume-screening tool the same as an expense-anomaly flagger. According to the skill, three inputs make the difference: whether you are a builder or a deployer of AI, where your red lines are, and what you require from vendors. It frames this as the gap between "an AI-governance AI tool" and "a tool that knows your posture."